**The default AWS credential chain in `ant` Bedrock calls**

The default AWS credential chain is where the `ant` CLI finds the credentials that sign its requests to Claude on Amazon Bedrock's `bedrock-runtime` endpoint. This applies to the latest version of `ant` when a Bedrock region is given through `ANTHROPIC_BEDROCK_REGION` or `--bedrock-region`. There is one exception: signing with credentials from the chain happens only as long as the environment variable `AWS_BEARER_TOKEN_BEDROCK` is not set.